# Four Assumptions About Claude Model Cost, Checked Against Measurements

The first three checks use Anthropic's internal defect-search benchmark, which ran on Claude Managed Agents over a corpus of about 22 million tokens and reports mean F1 and mean cost per run.

**"A larger model at low effort still beats a small model."** Not here. Claude Opus 5.5 alone at `low` effort scored 0.489 for $38 USD, and Claude Haiku 5.5 alone did better for less, at 0.577 for $25 USD. Claude Opus 5.5 needed `medium` (0.827, $200 USD) or `high` (0.850, $236 USD) to pass Claude Sonnet 5.5 alone (0.760, $103 USD).

**"The higher-scoring version costs more."** Claude Fable 5.2 alone, measured before its release, outscored Claude Fable 5.1 alone by 3.6 points at `low`, 3.8 at `medium`, and 6.1 at `high`. Its runs cost 32%, 37%, and 21% less at those levels.

**"Delegating to a cheaper model always loses quality."** It depends on the baseline. Claude Opus 5.5 at `high`, orchestrating Claude Sonnet 5.5 subagents, scored 0.831 for $139 USD. That was roughly even with Claude Opus 5.5 alone at `medium`, for 31% less. Against Claude Opus 5.5 alone at `high`, the pairing gave up 1.9 points and saved 41%. It beat Claude Sonnet 5.5 alone by 7.1 points.

**"A model given an advisor will consult it."** An advisor is a second model that the working model, the executor, can ask for help. On GPQA Diamond's 198 questions (October 7, 2026), Claude Haiku 5.5 and Claude Sonnet 5.5 each had a Claude Opus 5.5 advisor tool and no prompt requesting consultations. Neither made a single call. Their 0.5-point and 1.0-point edges over running alone were within run-to-run noise.